Before filing a support ticket, a developer of a trucking dispatch dashboard can check two dates. His symptom: a route-rules file is plainly visible in its Claude Enterprise project, yet search doesn't return it. His company encrypts its data with its own customer-managed encryption key (CMEK).

First, find when the file was added and when the key was added. If both happened on the same day, that is a possible cause, since content added on the day the key is added might be missing from search.

Second, see whether the key was added before December 10, 2026. If so, content added between key setup and that date might also be missing.

In either case, the gap might last only until the content is next updated. Updating the route-rules file once the key has taken effect, up to a day after setup, gets it indexed under the company's key.